**My teammate thinks the Woodstitch plugin is read-only and can't touch our account. I was also wondering whether it could post results somewhere or email people. What can it actually do?**

Your teammate is mistaken about the first part. According to its Claude marketplace listing, the Woodstitch — Human TTS & Voice AI Evals plugin has four tools that act on your account: `create_eval` creates and prices a study at no charge, `start_eval` spends account credit up to the quote you approved, `cancel_eval` stops a study, and `delete_file` deletes an uploaded file. As for posting or emailing, the listing states: "No tool sends messages, publishes, or changes access." The plugin can therefore spend credit and delete uploads, but by its listing it does not contact anyone, publish anything or alter who has access.